"How do I know every part actually works?" asks a QA analyst who has just loaded a newly built Claude Code plugin. Phase 7 of `/plugin-dev:create-plugin`, the guided workflow in Anthropic's plugin-dev plugin, supplies a verification checklist for the user to perform.

Three items head the list. Skills should load when triggered, which the analyst checks by asking questions with their trigger phrases. User-invoked skills, meaning slash commands, should appear in `/help` and execute correctly. Agents should trigger on appropriate scenarios.

Three more items are marked "if applicable", so they matter only when the plugin has those components. Hooks, the event-driven automation, should activate on events. MCP (Model Context Protocol) servers should connect. Settings files should work. A plugin made only of skills and agents needs just the first three checks.